**Q: For our ZDR offering, I planned to begin by splitting traffic into workspaces and deal with the paperwork last. Is that the right sequence for Claude API user profiles?**

The terms come first. If you offer your end customers (customers who use Claude through your product or platform) zero data retention (ZDR) in promptable offerings on certain Claude models, you begin by accepting terms that cover their traffic. After that, you check which end customers are eligible and split your traffic into workspaces. This ZDR work is one step of user profile setup, and you can start it before you finish creating profiles, sending their IDs on requests, and checking that requests carry an ID.